The `cold-start-interview` skill in Anthropic's Commercial Counsel plugin (`commercial-legal`, repository anthropics/claude-for-legal) specifies what happens when a user chooses a single playbook side. Claude records `**Active side:** sales` or `**Active side:** purchasing` at the top of `## Playbook` in the practice profile and writes the Part 2 playbook answers under `### Sales-side playbook` or `### Purchasing-side playbook`. Questions use that side's voice: "what's the cap we offer" for sales, "what's the cap we accept from vendors" for purchasing. The unused subsection keeps this pointer:

```
*[Not configured — run /commercial-legal:cold-start-interview --side <side> to build it]*
```